Before requiring campus login for Claude, a systems administrator named Tobias learns that many professors and students signed up on their own long ago with their university addresses. He needs a way to predict who will be affected.

When a university enforces single sign-on (SSO) on its Claude for Education account, existing users whose Free, Pro, or Team accounts use a university email fall into two categories:

1. Users who are added to the university's SSO application. They keep access to their existing accounts.
2. Users who are not added to it. They can still use "Continue with email" if "Enforce SSO for Claude.ai" is not enabled, and they cannot access their existing accounts if it is enabled.

Tobias can therefore sort people with one question: is this person in the SSO application?